**Cross-certificates in Chat and Cowork**

Cross-certificates between old and renewed private root certificate authorities (CAs) were ignored by Chat and Cowork on macOS and Linux starting with Claude Desktop v4.23118.0 (2026-11-05), in third-party deployments. If a gateway's or proxy's issuing CA names one by serial number, requests could fail with a certificate error. The fix was to place both roots and that issuing CA in the certificate store, then restart Claude.